A robotics firm has two software groups using Claude Code. The controls group runs it on the Claude API, while the simulation group uses Claude Platform on AWS. An operations developer wants one script that pulls both groups' activity into a single table.

The Claude Code Analytics API will cover just the first group. This Admin API endpoint, `/v1/organizations/usage_report/claude_code`, tracks Claude Code usage on the Claude API only. Other deployments of Claude Code are outside its scope, so the absence of the simulation engineers from its responses would not indicate a fault in the script.

For the controls group, the developer requests daily records with a Console Admin API key and a `starting_at` date. For the group on Claude Platform on AWS, Claude Code usage is viewed on the **Usage** page in the Claude Console instead. The resulting table should state which deployment it covers.